**The `starting_at` parameter of Get Per-User Token Usage**

`starting_at` sets the inclusive start of the range for the Claude API's legacy `GET /v1/organizations/analytics/user_usage_report` endpoint (Claude Enterprise plan, `read:analytics` scope). It takes a timezone-aware RFC 3339 timestamp and is the only query parameter in Anthropic's curl example, which passes it with `-G` and `-d`:

```bash
curl -G https://api.anthropic.com/v1/organizations/analytics/user_usage_report \
    -H 'anthropic-version: 2026-10-21' \
    -H "Authorization: Bearer $ANTHROPIC_API_KEY" \
    -d 'starting_at=2026-09-01T00:00:00Z'
```

The value must be no earlier than `2026-01-01T00:00:00Z` and, on the first page, must fall on a UTC day no more than 456 days before the current UTC day.